A deploy script for a car-parts lookup service stops at the step that saves the agent. The team had just added about forty approved sites, and nobody wants to check them one by one.

The response already points to the culprit. In Claude Managed Agents, breaking a rule for the `allowed_domains` or `blocked_domains` list of `web_search` or `web_fetch` returns HTTP 400 with `invalid_request_error`. The message names the list and the position of the bad entry, counted from zero:

```
allowed_domains.0: IP addresses are not supported...
```

Here `.0` means the first entry of the allow-list, and the cause is an IP address where a hostname belongs.

The check runs when an agent is created or updated. It also runs when a session is created or updated with `tools` supplied in the request, so the script should handle this 400 on those session calls too.